Record a skill is the Claude Cowork feature that turns a screen recording of a task into a skill Claude can run again. Part of the building work concerns tools and integrations. When Claude constructs the skill from the recording, it works out which tools and integrations that skill uses. The user's role is to record their screen while walking Claude through the task.